**Does `"oversized_image": "error"` get enforced during token counting, or only on the real Claude call?**

It is enforced on both. Claude's token counting endpoint, `messages/count_tokens`, handles that setting exactly as the Messages API does. If an embedded image block sets `"oversized_image": "error"` and the Messages API would reject the block, the counting request rejects it too, and you get no `input_tokens` value back.

In practice, the code that calls the counter has to handle that rejection, just like the code that creates messages. It also means the problem surfaces at count time, before you send the message. An embedded image here is one whose data is in the request, since the endpoint counts only base64 images.